Tomasz sells cycling gear online and wants several ad ideas that he can test against each other, with versions suited to each spot where an ad might appear. He also has a worry: he does not want a design tool putting anything live before he has decided to run it.

The skill canva-ad-creative, part of the Canva Design Skills - Automations.app plugin in the Claude marketplace, fits both points. According to its listing, it will "Design testable Canva ad concepts and placement-specific versions without launching ads." Testable concepts give Tomasz ideas to compare, and placement-specific versions give him a design for each spot. The last three words settle his worry, because launching ads is outside what the skill does. He gets it by adding the plugin, made by Automations.app, through the Add to Claude link.